**Resolution tier as an input to Claude coordinate handling**

Resolution tier, standard or high-resolution, is the property of a Claude model that sets its image limits, so code that handles coordinates has to know it. Take a 1075×1520 scan costing 2,145 visual tokens (28×28 pixel patches). A standard-tier model has 1,568 tokens to spend and shrinks the scan to 924×1307, although neither side reaches 1,568 px. A high-resolution-tier model has 4,784 tokens and keeps the original size, which means its returned pixel positions apply to the scan as it is.